**Haiku 4.5 or Haiku 5.5 for a Batch API job where some prompts are tiny and some are enormous? Asking purely about per-token price.**

Claude Haiku 4.5 has a single batch rate: $0.50 per million input tokens and $2.50 per million output tokens. Claude Haiku 5.5 is priced by prompt length. A request with a prompt of up to 100,000 tokens pays $0.05 input and $0.25 output per million tokens, and a request with a prompt over 100,000 tokens pays $0.25 and $1.25.

Even the higher Haiku 5.5 tier is half the Haiku 4.5 rate. For a forecast, sort your requests around the threshold, because each one is priced on its own. Prompt length counts all of a request's input tokens, including cache reads and cache writes.